"Availability" and "Coverage under your BAA" are two separate ratings that Anthropic gives each Claude Code and Cowork feature for a Claude Enterprise organization with the HIPAA configuration applied. Availability says whether members can use the feature. Coverage says whether the organization's Business Associate Agreement (BAA) with Anthropic applies to it. Both need checking, since an available feature may still be uncovered. Protected health information (PHI) should be processed only with a feature marked Covered.